After some weeks of running an agent that drafts replies for a travel agency's booking desk, the agency's technical manager wanted to see exactly what it had been retaining between sessions. He also wanted his own copy, and a say in which notes stayed.

Memory in Claude Managed Agents, which carries what an agent learns from one session into the next, allows all three because of how it is stored. Anthropic's changelog entry of April 23, 2026, which announced the feature in public beta for API accounts, explains that memories are stored as files. Developers can therefore export them, manage them through the API, and decide what an agent keeps. The manager can export the files to get his copy and read through them, then use the API to manage them according to what he wants the agent to retain.